`client_credentials` is the grant type, in its federated form, for hop one of Entra-mediated Workload Identity Federation (WIF) on Azure Kubernetes Service (AKS). The workload reads the Kubernetes-projected service account token from the path stored in `AZURE_FEDERATED_TOKEN_FILE` and redeems it at this Microsoft Entra endpoint:

```
https://login.microsoftonline.com/<TENANT_ID>/oauth2/v2.0/token
```

Entra answers with an access token of its own. Hop two hands that Entra-issued token to the Anthropic SDK as the identity token, and the SDK exchanges it for the short-lived Anthropic access token used to call the Claude API.